**Higgsfield AI: An Overview**

Higgsfield AI is an AI creative production platform built for marketing teams, agencies, and filmmakers. It appears on the Claude Marketplace with the label "Powered by Claude", and its listing states its purpose in one line: "Turn creative briefs into videos, images, and ads for creators and marketing teams." A creative brief, a short description of what a piece of work should achieve, is the input. Visual content is the output.

The listing presents Higgsfield as a single place for the whole process. An idea can be developed into a film or a campaign there, with the user generating visuals and refining them along the way. Videos and images are made with what the listing calls "leading generative models", all within one workspace.

Claude is involved in two ways. The first is Higgsfield Supercomputer, which is powered by Claude. Its role, as the listing describes it, is to help people work through creative decisions and put their ideas into production.

The second is Higgsfield MCP, which users connect to Claude. With the connection in place, a person can develop an idea with Claude and then generate images, videos, and voiceovers in that same conversation. The listing files this capability under the heading "Create directly from Claude".